**Keeping an active project out of a cleanup**

Some items on a cluttered desktop need to stay as they are, such as the folder holding a project that is still underway. To keep them out of a reorganization, tell Claude about them as you begin. This applies when you start a file-organizing task in Claude Desktop: along with granting access to your desktop or a folder, name whatever Claude should leave alone before it begins sorting files into a new folder structure.